Comparing Claude Opus 5.5 with Claude Fable 5.2 by solve rate under token limits calls for care. Their results went through different versions of the grading code, and each figure at 64,000 or 128,000 tokens reflects a single run. For both models, an attempt ended as soon as a turn reached the limit, and a safety refusal was scored as a failure. Each of roughly 130 internal repository tasks got one attempt from a plain API agent loop. These conditions define Anthropic's output-cap benchmark.